**Q: I manage our CI budget and I'm less interested in individual failures. Is the CircleCI integration for Claude only a debugging aid?**

It goes beyond troubleshooting single runs. The CircleCI MCP Server, the CircleCI-hosted server that links Claude to your pipelines, also supports broader pipeline health and efficiency work. For your budget, Claude can identify underused resource classes, which helps you right-size compute and control costs. Under the same heading, Claude can list the artifacts produced by your builds, so you can retrieve build outputs without hunting through the UI. Among the connector's tools are `get_job_resource_usage` and `list_job_artifacts`.